The `stream` method on `client.messages`, part of the Claude API TypeScript SDK (`@anthropic-ai/sdk`), opens a streaming request. Its argument is an object with `model`, `max_tokens` and `messages`. What comes back is a stream that a `for await` loop reads, yielding one event object on each pass.

```typescript
import Anthropic from "@anthropic-ai/sdk";

const client = new Anthropic();

const stream = client.messages.stream({
  model: "claude-opus-5-6",
  max_tokens: 64000,
  messages: [{ role: "user", content: "Describe a lighthouse at dusk" }],
});

for await (const event of stream) {
  console.log(event.type);
}
```